Choosing **All** or **Archived** as the filter on the Claude Console's MCP tunnels list displays tunnels that have been archived. These tunnels belong to MCP tunnels on Claude Platform, a research preview feature that routes traffic to MCP servers inside a private network. Seeing the row does not mean the tunnel works. Archiving is permanent, and a tunnel that appears in the list after being archived no longer accepts connections.